Grant Guardian, the Patrick J. McGovern Foundation's Claude-powered tool for reviewing nonprofit finances, does not produce a yes-or-no decision or a single composite score. Nick Cain, the foundation's Vice President of Strategy & Innovation, said, "We do not position or expect the tool to be used as the deciding factor." The foundation's aim is to standardize how funders identify areas that need clarification or deeper conversations with a nonprofit.